A developer building a recipe-planning app wants to try a few prompts in the browser before writing any backend code, and then see what the real call would look like. She remembers a Claude Console tool called Workbench but can't find it under that name.

Since August 18, 2026, Workbench has been called playground, and it lives at platform.claude.com/playground. Playground supports every Messages API parameter, so any setting she plans to send from her app can be tried there first. Each run displays the full SDK request together with the API response, which gives her the exact shape to build against. If she later wants the app to look things up online or run calculations, playground includes templates that demonstrate API features such as web search and code execution.